Forty thousand survey comments from a transit authority's riders need tagging by theme before next month's board meeting. The analyst's script opens a live stream for each comment and prints the words to a terminal that nobody watches.

Batch processing on Claude Platform is the better match. It processes large volumes of requests asynchronously and is meant for work that does not need real-time responses. Streaming on the Messages API serves a different purpose: it delivers one response incrementally, as server-sent events, so that text can be handled while it arrives.

The deciding question is whether anyone is waiting on each reply. For the survey backlog, only the finished set of tags matters, so the comments belong in batch processing. If the authority later adds a rider-facing chat where answers should show up as they are written, that feature would call for streaming.